**Q: I run the MCP Inspector CLI with `--config ./mcp.json` all the time, but `servers/add` rejects it. Why can't I add a server to that file?**

The catalog-editing methods don't write `--config` files. `servers/add`, `servers/edit`, and `servers/remove` can change only the writable catalog, the Inspector's list of saved servers, and combining any of them with `--config` is refused. You reach the writable catalog in one of three ways: pass `--catalog`, set the `MCP_CATALOG_PATH` environment variable, or rely on the default catalog.

```bash
mcp-inspector --cli --catalog ~/.mcp-inspector/mcp.json --method servers/remove --server my-server
```

`--config` remains valid when you want to connect to a server named in a file:

```bash
mcp-inspector --cli --config ./mcp.json --server myserver --method tools/list
```